**I have a list of tools that I pass to Claude on every call. Do I need to flag each one to get them cached?**

No, only the last one. To cache tool schemas with Claude's prompt caching, add a `cache_control` field with the value `{"type": "ephemeral"}` to the last tool in your tools list. In Python, work on copies so your original definitions stay unmodified:

```python
tools_clone = tools.copy()
last_tool = tools_clone[-1].copy()
last_tool["cache_control"] = {"type": "ephemeral"}
tools_clone[-1] = last_tool
params["tools"] = tools_clone
```

The first request writes the tool schemas to the cache, and later requests with identical schemas read them back. Nothing is written if the tools fall under the minimum cacheable length, and changing one character in a tool description invalidates the entry.